**Q: I've been assuming the virtual camera frame in Zoom Apps SDK camera mode is 1280x720 by default. Correct? And how would I read the actual size rather than hardcode it?**

Correct, 1280x720 is the default. The frame size is called `renderTarget`, and it comes back in the result of `zoomSdk.config()`. The camera mode example in the Zoom plugin from Anthropic's knowledge-work-plugins repository stores that result as `config`, reads the width and height with optional chaining, and falls back to the defaults when the values are missing:

```javascript
// config is the result of await zoomSdk.config(...)
const rtWidth = config.media?.renderTarget?.width || 1280;
const rtHeight = config.media?.renderTarget?.height || 720;
```

The example then passes `rtWidth` and `rtHeight` as the width and height in draw calls that should fill the whole frame.